**Claude Tag Activity page won't open for me. Permissions issue?**

Most likely, yes. The Activity page in admin settings opens only for Owners of your Claude organization, so it won't be available to you without that role.

You can still review some of Claude Tag's activity. The other audit trails are visible to anyone with access to the surface they live on. If you can read a Slack channel, you can read the threads where Claude works. If you have access to a connected service's audit log, you can see Claude's actions there under the service account your organization provisioned. For the Activity page's own tabs (Scheduled work, Memory and Network events), you need an Owner to open it.